**Hedging: definition and safety condition**

Hedging means launching a duplicate attempt at a Claude API task when the first one reaches a chosen deadline, then keeping the result of whichever attempt completes first. Both attempts may actually execute, so hedged requests are appropriate only for operations that are safe to run twice. The technique is one of the levers for bounding the slowest tasks.